Less than a day was all it took one elementary-school tutoring company to get started with Claude, by its founder's account. He gave two reasons for going all-in with Anthropic: its strong reputation for AI safety, and its focus on delivering real value over hype. The founder is Tim Novikoff, and the company, profiled in an Anthropic case study, is the AI tutoring platform Super Teacher.